**The wait tool, written seven ways**

Async tools on the Claude Messages API let an application answer a slow tool call at once with a `tool_result` whose `status` is `"running"`, then deliver the outcome later. The feature depends on one extra entry in `tools`: the wait tool. A model such as `claude-opus-5-6` calls it when it has nothing else to do or say until a result arrives, and the application does the waiting by holding back its answer. Each declaration below sets the longest single wait to 600 seconds.

TypeScript and Ruby spell out all three fields: type, name and limit. In TypeScript the object is an element of an `Anthropic.ToolUnion[]`.

```typescript
{ type: "wait_20261101", name: "wait", max_wait_seconds: 600 }
```
```ruby
{type: "wait_20261101", name: "wait", max_wait_seconds: 600}
```

C#, PHP and Rust supply a type named `WaitTool20261101`, and the code sets only the limit. The C# object goes in a `List<ToolUnion>`, the PHP class is `Anthropic\Messages\WaitTool20261101`, and Rust passes the value to `add_tool`.

```csharp
new WaitTool20261101 { MaxWaitSeconds = 600 }
```
```php
WaitTool20261101::with(maxWaitSeconds: 600)
```
```rust
.add_tool(WaitTool20261101::new().max_wait_seconds(600))
```

Go and Java add a layer: the tool is placed inside a named variant of the tool union. Go passes the number through `anthropic.Int`, and Java writes it as a long, `600L`.

```go
{OfWaitTool20261101: &anthropic.WaitTool20261101Param{MaxWaitSeconds: anthropic.Int(600)}}
```
```java
ToolUnion.ofWaitTool20261101(WaitTool20261101.builder().maxWaitSeconds(600L).build())
```

The API measures no timeout and keeps no connection open during a wait. It tells Claude the limit, and the application's own code applies it.